How does Claude get a picture of when an optional tool parameter belongs in a call, which format a value should follow, or how a complex input is put together? One route is through sample inputs that are placed in the prompt together with the tool's schema, where they act as patterns for well-formed calls. In the Claude API, developers supply those samples through the tool definition's `input_examples` field.